**How do I turn on Entra Workload Identity for an existing AKS cluster so pods can authenticate to the Claude API? Do I install the webhook myself?**

One Azure CLI update enables both the cluster's OpenID Connect (OIDC) issuer and workload identity. Then save the issuer URL, which you need later for the federated credential on your managed identity:

```bash
az aks update \
  --resource-group <RESOURCE_GROUP> \
  --name <CLUSTER_NAME> \
  --enable-oidc-issuer \
  --enable-workload-identity

AKS_OIDC_ISSUER=$(az aks show \
  --resource-group <RESOURCE_GROUP> \
  --name <CLUSTER_NAME> \
  --query oidcIssuerProfile.issuerUrl -o tsv)
```

No separate webhook install is needed on Azure Kubernetes Service (AKS). Enabling workload identity puts the `azure-workload-identity` mutating webhook in place for you, and that webhook injects the Azure identity environment variables into pods. Manual deployment applies only to clusters that aren't AKS.